**Q: We evaluate coding models carefully before committing to a vendor. Did Cognition do any testing of Claude, and what did they conclude?**

A: Yes. Anthropic's Problem Solvers page recounts that when Cognition got early access to a new Claude model, co-founder and CEO Scott Wu ran it against the company's toughest benchmark, and it held up. The model version and the score are not given. By that point Cognition had spent months trading notes with the Anthropic team, and the partnership deepened afterward. Wu's own assessment reads: "The models Anthropic built have been pretty clearly ahead of the curve. Engineers are going three, five times faster — and just shipping so much more."